A quantitative developer supporting a trading desk has been told to package the traders' routine number-crunching so Claude can run it, and he wonders which jobs to cover first. Anthropic's guide "The AI Investment Firm" names five examples of standard desk analyses that traders can run through skills in a sandbox:

- transaction cost analysis (TCA)
- markouts
- P&L explain
- event studies
- venue comparison

The guide introduces these with "such as", so they are examples and the list is open to other standard analyses that a desk runs. In the guide's setup, traders reach the skills through Claude Code or a lightweight agent app inside the sandbox, and Claude produces the notebook and the charts for the analysis.